Sealed Safety Data cleanup is Anthropic's job when Enterprise Frontier Safeguards (EFS, in beta) runs on Claude Platform with an Amazon S3 bucket. The customer sets up nothing for it. Anthropic deletes each object from the customer's bucket once everything inside is past the retention period, which is up to 28 days after the request is sent. Old versions and some objects stay longer than that. The category covers prompts, responses, and model reasoning, encrypted in Anthropic's format.